# How to Read a Decoupled MCP Request Definition

The Model Context Protocol (MCP) proposal SEP-1319, created on 2025-08-08, splits a request's definition in two. These steps show how to read the pair, using the TypeScript interfaces for `tools/call`.

```ts
export interface CallToolRequestParams extends RequestParams {
  name: string;
  arguments?: { [key: string]: unknown };
}

export interface CallToolRequest extends Request {
  method: "tools/call";
  params: CallToolRequestParams;
}
```

1. **Start with the payload to learn what is exchanged.** `CallToolRequestParams` is a top-level schema with a required `name` string and an optional `arguments` object. It belongs to what SEP-1319 calls the data layer: the transport-agnostic "what" of the request.

2. **Turn to the wrapper to learn how it is sent.** `CallToolRequest` is the JSON-RPC object. It fixes `method` as `"tools/call"` and types `params` by referring to `CallToolRequestParams`. This is the transport layer, the protocol-specific "how".

3. **Skip the wrapper when only the data matters.** Before the split, developers had to work through the JSON-RPC transport structure in their heads just to understand the core data. SEP-1319 listed that loss of clarity as a motivation, because it raised cognitive load and made correct implementation harder. A named payload schema can be read without that step.

4. **Confirm the fields against the current specification.** The interfaces above are the ones in SEP-1319, which is Final and preserved as a historical record of the accepted design. Later protocol changes do not appear in it. The current MCP specification and its changelog hold the authoritative requirements.